Picture a checkout with nothing uncommitted, on a branch whose commits either all exist on the default branch already or would leave it unchanged if merged. A pull request from there would carry nothing. There are two ways forward: check out the branch where your work lives, or make a change on this one. In Claude Code, `/ship`, the command that opens pull requests, describes this state with the message `there is nothing here to open one for`.